**Q: I set up a local MCP server in Claude Desktop under Settings > Developer and the app acts like it doesn't exist. We're on Claude for Government. What gives?**

Your administrator most likely has **Let members add their own connectors** switched off, which is its default. That setting allows members to add connectors of their own in Claude Desktop as local MCP servers under **Settings**, then **Developer**. While it is off, Claude Desktop ignores connectors that members already added under **Developer**, so an existing entry has no effect. A tenant administrator or organization owner can turn it on from the **Integrations** category of the admin portal's **Config** page. It applies to Claude Desktop.